**How do I notice a failure while auto-paging?**

*I'm using `ListAutoPaging` in the Anthropic Go SDK to walk my message batches, but nothing inside my loop returns an error. Where does it show up?*

Check `iter.Err()` once the loop has finished. A `.ListAutoPaging()` method gives you an iterator over the items on all pages of a Claude API list endpoint, and it fetches further pages automatically as needed. `iter.Next()` drives the loop, `iter.Current()` returns the item, and the error check follows:

```go
iter := client.Messages.Batches.ListAutoPaging(context.TODO(), anthropic.MessageBatchListParams{
	Limit: anthropic.Int(20),
})
for iter.Next() {
	messageBatch := iter.Current()
	fmt.Println(messageBatch.ID)
}
if err := iter.Err(); err != nil {
	panic(err.Error())
}
```